After the company-wide introduction to Claude Enterprise, a procurement team lead hears the same comment from her buyers: it looked nice, but nobody showed how it applies to supplier comparisons or contract summaries.

Department-level enablement is the part of a Claude Enterprise training program made for this gap. It consists of targeted sessions built around a team's actual workflows, rather than general basics. The administrator guide recommends giving the sessions an executive sponsor to signal leadership support. The rollout team partners with team leads like her to identify high-value use cases, and provides ready-to-use prompt templates that people can take back to their desks.

The work continues past the first session. A follow-up is scheduled 2–4 weeks later to address the questions that come up once the buyers have used Claude on real tasks.